Responses from the Claude API arrive faster when the model has less input to process and less output to generate, both counted in tokens. Cutting has to be weighed against how clear the prompt stays and how good the output is, and a developer might need to experiment to settle that trade-off. The latency strategy built on this relationship is prompt and output length optimization.